**Q: It's a finance workbook, so I figured datapack-builder would put dollar signs on the store and headcount numbers too, for consistency. Is that so?**

It isn't. The datapack-builder skill in Anthropic's Investment Banking plugin marks the opposite rule as critical for its Operating Metrics tab: "NO dollar signs on operational metrics. These are quantities, not currency." Claude is told to write whole numbers with commas, so a count appears as 1,250 and not $1,250. Rates are shown as percentages, for example 95.0%. The units must be clearly specified, whether they are customers, employees, stores, square feet or something else, and the numbers are right-aligned.